MSApps Mac Agent Hygiene is a plugin listed in the Claude marketplace. Its job is to keep a Mac that runs Claude Code agents from filling its disk. The plugin does this with two mechanisms working together: a LaunchAgent that runs daily, and an MCP server. According to its listing, the cleanup covers regenerable caches and stale git worktrees.